**Worked example: from a DEX question to a shared link with Allium**

Allium is a connector in the Claude marketplace for querying and analyzing blockchain data in Claude, and its listing says a user can go from a question to an analysis in one conversation. This example follows one of the listing's own sample requests through the saving and sharing features it describes.

**The question.** An analyst types, "Compare DEX volume across chains this month." A DEX is a decentralized exchange. The listing's other two samples are "Show this wallet's holdings and P&L" and "Chart ETH's price over the last 90 days."

**Keeping the result.** The listing says results can be saved as Explorer queries. Five tools carry that name: `create_explorer_query`, `get_explorer_query`, `list_explorer_queries`, `run_explorer_query`, and `delete_explorer_query`. Going by the names, the DEX comparison would be saved with the create tool, found again with list or get, and executed with run.

**Adding a chart.** Charts can be added to the work. The connector has three tools for Explorer visuals: `create_explorer_visual`, `get_explorer_visual`, and `delete_explorer_visual`.

**Building on it.** Three more capabilities in the listing apply after that point. The analyst can build a dashboard, schedule refreshes, and share a public link.

Taken together, the listing names five things to do with a result: save it as an Explorer query, add charts, build dashboards, schedule refreshes, and share public links. Eight of the connector's listed tools have "explorer" in their names, five for queries and three for visuals.